Permission trouble or a passing glitch? A utility-bill explainer's developer can't tell why flagging a power company as eligible for zero data retention (ZDR) keeps failing, though the request includes the `platform-efs-attestation-2026-11-05` beta and a current list version ID.

Marking uses `POST /v1/user_profiles/{id}`, and its access problems sort by status:

| Status | Cause |
| --- | --- |
| `400` | The organization has no access to Anthropic's eligibility list. |
| `403` | The credential lacks the developer role or higher. |
| `403` | The organization can't mark end customers. |
| `503` | Anthropic couldn't check access. |

A `503` calls for trying again. For a `403`, the developer first checks the credential's role. If the organization can't mark end customers, two checks follow: that the company accepted the Platform Zero Data Retention terms, and that the credential belongs to the organization that serves those end customers.